The conversation composer, the input where users write messages to Claude, can remain available while an MCP App is in full screen mode. An MCP App is an interactive interface that appears within Claude's conversational flow, and keeping the composer visible lets users continue talking to the app through Claude. Developers should design the full screen UX so that it works alongside the composer.